The `redacted` content block in Claude Managed Agents (beta) travels in one direction only, from the platform to the client. It appears as the message content `[{"type": "redacted"}]` when an advisor model, consulted mid-turn by the primary thread, has a policy of returning redacted results. Clients cannot send such a block to a session themselves. Any event from the client that contains one is rejected with a 400.